**Which ID to pass when adding or removing a telemetry destination's workspace**

Adding a workspace to a telemetry destination is a POST, and taking it off is a DELETE, both on /v1/organizations/telemetry_destinations/{destination_id}/workspaces/{workspace_id}. The path holds two IDs, but Anthropic's Go SDK accepts only one as a positional string: the workspace ID, followed by a params struct. Listing is the exception on this service, since `Workspaces.List` takes the destination ID positionally. The two write methods are `Add` and `Remove`.

```go
client.Organization.TelemetryDestinations.Workspaces.Add(ctx context.Context, workspaceID string, body anthropic.OrganizationTelemetryDestinationWorkspaceAddParams) (*anthropic.TelemetryDestinationWorkspace, error)
client.Organization.TelemetryDestinations.Workspaces.Remove(ctx context.Context, workspaceID string, body anthropic.OrganizationTelemetryDestinationWorkspaceRemoveParams) (*anthropic.DeletedTelemetryDestinationWorkspace, error)
```